The review-reputation skill in Anthropic's Small Business plugin designs a win-back, an outreach to a customer who has stopped buying, as one message per customer. Each message references something real: what the customer bought, what was fixed, or the season their equipment gets serviced. The skill rejects generic "we miss you" mail on the grounds that it is exactly what these customers already delete.